Sticky notes cover the wall of a wedding caterer's office: the support chat should price menus, check open dates and maybe look up deposits. The developer already has a Claude prompt full of static company information and does not know where to begin on the live parts.

These jobs call for client-side tool use on the Claude API, in which Claude signals that a tool should run and supplies arguments, while the application does the work. The first step is an inventory: list every external tool or API that the prompt should use. For the caterer, that could be the pricing service, the booking calendar and the payments lookup.

A first version can be small. Anthropic's car insurance support chatbot, written in Python for `claude-opus-5-6`, starts with a single tool, `get_quote`, which calculates a quote. The caterer could likewise begin with menu pricing alone.